"We asked for no output, so why is there a charge?" The question comes from the person who tracks spending for an aquarium's audio-guide app, which loads its species notes into Claude shortly before opening.

The app uses prompt cache pre-warming on the Messages API: a request with `max_tokens: 0` that stores the prompt up to its `cache_control` breakpoint and generates nothing. Only the output side is free, with zero output tokens billed. When the prefix is not already cached, the call incurs a cache write charge exactly as any other request would.

The response shows whether that write took place. With the Python SDK, where `prewarm` is the message returned by `client.messages.create`:

```python
print(prewarm.usage.cache_creation_input_tokens)
```

A value such as `5120` means that many tokens were written to the cache. Logging `usage.cache_creation_input_tokens` on each morning's call lets the team match the charge to the write.